**Q: I've got years of client notes in Wealthbox. What is the integration with Claude for Financial Advisors supposed to let me do with them?**

A quote about Wealthbox in Anthropic's Claude for Financial Advisors announcement said the integration lets advisors bring the client context they have built in Wealthbox straight into Claude. It named three example tasks: preparing for meetings, handling follow-up and drafting communications. Throughout that work, according to the quote, everything stays connected to the CRM that the practice runs on. Anthropic's own description is that Wealthbox connects Claude to client records and meeting history to power onboarding, meeting prep and follow-up. Claude stages CRM updates and draft client communications for the advisor's review and approval.